`anthropic-version` and `anthropic-beta` are the two optional headers accepted by Get Bundle Domain, the Claude API's beta Claude Tag endpoint that retrieves one Bundle Domain (a network rule of a Bundle). `anthropic-version` is a string, and `anthropic-beta` is an array of AnthropicBeta values. Anthropic's example request for the endpoint sets them as follows:

```
anthropic-version: 2026-10-21
anthropic-beta: experimental-claude-tag-2026-10-21
```